For weeks, a Java aquarium-care reminder service has formatted an undocumented numeric field from Claude API responses without trouble. Then a test feeds it a string in that spot, and the code below throws instead of skipping the value:

```java
String text = value.accept(new JsonValue.Visitor<>() {
    @Override
    public String visitNumber(Number value) {
        return "It's a number!";
    }
});
```

The object receiving `accept` is a `com.anthropic.core.JsonValue` from the Anthropic Java SDK. A `JsonValue.Visitor` has a method for each kind of value: `visitNull`, `visitBoolean` and `visitNumber`, plus `visitMissing`, `visitString`, `visitArray` and `visitObject`. Every method left unimplemented delegates to `visitDefault`, and `visitDefault` throws by default. The string reached the unimplemented `visitString`, fell through, and caused the exception.

Two fixes are available. The developer can implement `visitString` for that one type, or override `visitDefault` so that all unhandled types get a fallback result.